**Q: Okay, Claude Code is installed and I'm staring at an empty prompt. What do people actually ask it first?**

Start with whatever has been bugging you all week. Three first tasks work well, and none of them needs setup:

1. Fix something annoying: "the test in [file] is flaky — figure out why"
2. Get oriented in code you didn't write: "walk me through how [module] works"
3. Sanity-check before you push: "look at my working diff and tell me what looks risky"

Swap [file] and [module] for real names from your repository. To begin, open the Code tab in Claude Desktop and pick your repo, or `cd` into it and run `claude`. Another easy start is to pick the bug you've been avoiding and paste its error message in.